**Still on `claude-opus-4-6`. Do I need a newer model before skills work in Claude Managed Agents?**

No upgrade is needed, because `claude-opus-4-6` is supported. Skills in Claude Managed Agents (beta, header `managed-agents-2026-04-01`) work with these models:

- **Fable:** `claude-fable-5-2`, `claude-fable-5-1`, `claude-fable-5`
- **Mythos:** `claude-mythos-5-2`, `claude-mythos-5-1`, `claude-mythos-5`, `claude-mythos-preview`
- **Opus:** `claude-opus-5-6`, `claude-opus-5-5`, `claude-opus-5`, `claude-opus-4-8`, `claude-opus-4-7`, `claude-opus-4-6`, `claude-opus-4-5-20251101`
- **Sonnet:** `claude-sonnet-5-6`, `claude-sonnet-5-5`, `claude-sonnet-5`, `claude-sonnet-4-6`
- **Haiku:** `claude-haiku-5-5`, `claude-haiku-4-5-20251001`

Two of the IDs carry a date suffix, `claude-opus-4-5-20251101` and `claude-haiku-4-5-20251001`, so copy those in full. A skill, in this product, is a reusable, filesystem-based resource that gives the agent expertise in a particular domain.